A paralegal has to pull the Zoom chat files attached to an existing legal matter, while her supervising attorney wants to be able to open new matters and close out old ones. The IT lead building their tool wonders whether one permission fits both people.

Zoom's classic OAuth scopes, listed in the Zoom plugin's `classic-scopes.md` reference in anthropics/knowledge-work-plugins, split this in two. A scope is a named permission an app requests. `chat_history_legal_hold:read:admin` covers List legal hold matters, List legal hold files by given matter, and Download legal hold files for given matter, which is all the paralegal needs. `chat_history_legal_hold:write:admin` includes those same three APIs and adds Add a legal hold matter, Update legal hold matter and Delete legal hold matters. The attorney's tool requests the write scope, since it creates, changes and removes matters.